Before switching a genealogy research assistant to a different model, its developer wants to know which of her tuned settings will survive. The agent runs on `claude-opus-5-5` with a chosen effort level and a pin to US inference.

In Claude Managed Agents (beta), a `model` value in an update replaces the stored model object whole, so model fields left out are lost. Sending `model` without `inference_geo` clears the geo pin. The single exception is `effort`: when omitted, it keeps the stored level if the model `id` is unchanged, and resets to the new model's default if the `id` changes.

Because she is changing the `id`, both settings need restating in her Python call:

```python
updated_agent = client.beta.agents.update(
    agent.id,
    version=agent.version,
    model={"id": "claude-opus-5-6", "effort": "high", "inference_geo": "us"},
)
```